"Get me ready for my afternoon meeting" is all that a school's fundraising officer has typed so far, and she suspects it is too vague to produce anything useful.

Anthropic's Claude Cowork product guide advises naming the people, the topic and the timebox when asking Claude Cowork for meeting prep. It adds that the more specific the user is about what decision the meeting is about, the more useful the synthesis. The guide's example opens this way: "I have a meeting at 2pm with Sarah Chen from Acme about the Q3 partnership review."

The guide also says that asking for the "top three" rather than a dump forces better prioritization. Its example requests "the three things I should go in knowing and the two open questions to raise." The officer rewrites her request with the donor's name, the time, and the pledge being decided.